**Q: Where is the fact-checking command defined in Anthropic's research agent demo, and how do I call it?**

The `/fact-check` slash command of the multi-agent research system in Anthropic's GitHub repository anthropics/claude-agent-sdk-demos is defined in one Markdown file, `research-agent/.claude/commands/fact-check.md`. You invoke it by typing the command followed by the statement you want checked:

```
/fact-check <claim>
```

Its job is to fact-check claims or verify information. The research agent's README lists it among the system's slash commands, next to `/research <topic>`, `/competitive-analysis <company>` and `/market-trends <industry>`. To see exactly what the command asks Claude to do, open `fact-check.md`, which holds both the verification process and the report format.